**Reading checks and comments in a limited watch**

A limited watch, Claude's reduced follow-up on a pull request in a Claude Code session that doesn't get `/ship`'s commit and push, can also read checks and new comments on gitlab.com, bitbucket.org, and dev.azure.com. To enable this, create a token on the host and save it in git. The watch further needs a terminal session, an HTTPS remote, and a pull request that is open when the watch starts. The ability is unavailable if the HIPAA configuration is applied or if `CLAUDE_CODE_DISABLE_NONESSENTIAL_TRAFFIC` is set.